Serving Claude to your own end users changes how you can get a record of views by Anthropic personnel. Simply asking for it is not an option for such a platform, though attaching a customer-managed key can enable it. Do you offer Enterprise Frontier Safeguards to your customers? Then follow the separate guidance about when and where the feature turns on. Your Anthropic account representative is the person to discuss the use case with, and the feature to ask about is Access Transparency.